Zocdoc, the plugin for finding and booking care from within Claude, includes a figure about appointment timing in its Claude marketplace listing. The listing states: "One in three appointments take place within 48 hours of booking." This statistic comes directly after the listing's claim that users can find the right care and get seen sooner.